**My session list at claude.ai/code is full of names like `myhost-graceful-unicorn`. Where do those come from, and how do I get something readable?**

Those are auto-generated names from Claude Code's Remote Control server, `claude remote-control`, used when you don't supply a name. The first part is a prefix that defaults to your machine's hostname. For a title of your own in the session list, pass `--name`:

```bash
claude remote-control --name "My Project"
```

If generated names are fine but you'd like a different prefix, set one with `--remote-control-session-name-prefix`:

```bash
claude remote-control --remote-control-session-name-prefix workstation
```

Setting the `CLAUDE_REMOTE_CONTROL_SESSION_NAME_PREFIX` environment variable has the same effect as that flag. The prefix applies only to auto-generated names, so it matters when no explicit name is set.